# Worked example: adding a reviewer to the assistant-ui × Claude Managed Agents quickstart

Suppose the base app, a Next.js chat with a spreadsheet analyst agent, is working, and you want a second agent to check the analyst's figures. The quickstart's CLAUDE.md calls this extension the multiagent red-team pass.

The agent definition changes first. In `agents/spreadsheet-analyst.md` you add a roster so that the analyst hands its numbers to a toolless reviewer:

```
multiagent: { type: "coordinator", agents: [...] }
```

The exact shape should come from the `shared/managed-agents-*.md` docs in the `/claude-api` skill. Publishing takes one command with no further arguments:

```
ant apply --yes
```

The edit becomes a new version of the agent, and the next session picks it up.

At this point the handoff does not yet show in the chat. The messages that assistant-ui renders are produced by `lib/managed-agents/reducer.ts`, which folds each session's event log into them. The handoff events, `session.thread_created` and `agent.thread_message_sent/received`, already come in on the stream, but the reducer currently ignores them. The extension therefore needs a rendering branch as well, and whatever you add to the reducer must stay free of fetch, React and clocks.

Handling new events changes the event mapping, which is the condition for running `npm test`, the reducer's golden-turn test. You can also run `npm run typecheck`, which is `tsc --noEmit`, and then try a new conversation with `npm run dev` at http://localhost:3000, an address bound to localhost only.